**My environment key doesn't work for updating work item metadata**

*I assumed the environment key covered every call under `/v1/environments/.../work`. When I use it on the update call, it gets refused. Should I pass the work item's `secret` instead?*

No, the `secret` is refused too. The Claude API's beta Update Work Item endpoint, `POST /v1/environments/{environment_id}/work/{work_id}`, rejects both the environment key and the work item's `secret`. The credential it accepts is a Claude API key, which you can send as a bearer token:

```bash
-H "Authorization: Bearer $ANTHROPIC_API_KEY"
```

The exception is when you call through a cloud platform. On Claude Platform on AWS, or on Claude Models on Google Cloud (Anthropic managed), authenticate with that platform's own credentials in place of the Claude API key.